The head of a hospital's facilities crew keeps sending long weekly reports full of maintenance jargon, and the executives admit they stop reading after the first paragraph. He wants to know who a weekly status note is really for and how long it should run.

The 3P updates guide in the internal-comms skill of Anthropic's anthropics/skills repository gives Claude a clear answer. A 3P update, short for "Progress, Plans, Problems," is written mainly for executives, leadership and other teammates. These readers have some context on what the team does, but not a lot. The update is meant to be very succinct and to the point, something a person can read in 30 to 60 seconds or less. For the facilities lead, that means writing for a reader who roughly knows the crew's job and has at most a minute to spare.